# Worked example: reading the road trip planner's two agent files

The road trip planner quickstart (anthropics/claude-quickstarts) defines its Claude Managed Agents in Markdown files, where frontmatter is the configuration and the prose is the system prompt.

```markdown
# agents/plan-reviewer.md
---
name: Plan reviewer
model: claude-opus-5
tools:
  - type: agent_toolset_20260401
    default_config:
      enabled: false
---
You review road trip itineraries drafted by another agent. ...

# agents/roadtrip-planner.md
---
name: Road trip planner
model: claude-sonnet-5
multiagent:
  type: coordinator
  agents:
    - ./plan-reviewer.md    # ant apply sends {type: agent, id, version}
---
```

**The roster.** The planner drafts on `claude-sonnet-5` and is a coordinator with one roster entry, given as a file path. `ant apply` creates the `claude-opus-5` reviewer first, then replaces the path with `{type: agent, id, version}`, the reviewer's ID and version.

**The toolset.** Setting `enabled: false` under `default_config` makes the reviewer's tools deny-by-default. The README gives two reasons. It is a security boundary, because a poisoned draft has no tool to reach. It also keeps the review fast, because the reviewer judges the draft text alone.

**How the critique returns.** A reviewer without tools can still answer. Agent-to-agent messaging in Managed Agents is platform machinery rather than a tool, so the reply routes back to the planner even with the toolset disabled.

**What the files leave out.** Neither file mentions a queue, a webhook or a second session, and none is needed: the review costs one extra agent. The reviewer runs as a thread inside the planner's session. Its lifecycle events cross-post to the event stream the page already has open, and the messages between the agents are persisted as events, so reloading the page keeps the exchange.